**Any way to check my issuer URLs before the Claude Console creates a pile of Workload Identity Federation resources?**

Yes. The **Connect workload** wizard offers **Verify issuer**, an optional dry run of the issuer configuration that happens before any resource is created. The issuer is the record that registers your OIDC identity provider with your Anthropic organization.

During verification, Anthropic tries to fetch the JWKS (the public keys that validate your provider's JWT signatures) from the URLs you typed, and to parse it. An unreachable endpoint or a configuration slip shows up at this point. You can skip the step, but it is a cheap early check. It covers the keys; the token exchange from your workload is tested at a later step, once the resources exist.